In Claude Academy's "AI Fluency for educators", participants learn to produce four kinds of teaching material through AI collaboration: lecture slides, study guides, in-class exercises, and assessments. The collaboration is grounded in the teaching context that the participant has already established, which covers pedagogical values, constraints, and student profile.